# Acceptance checklist before teams start using the gateway

Use this list to sign off a Kubernetes installation of `cma-egress`, the egress gateway in self-hosted Claude Managed Agents. The gateway keeps secrets out of sandboxes by inserting them into outbound requests.

**1. The sandbox values match the cluster.** In `cma-values.yaml`, `egress.mode` reads `gateway`. Under `egress.gateway`, `serviceIP` equals the address chosen for the gateway, while `serverService` and `serverEgressService` match what `kubectl -n cma-server get svc` lists. Expect `cma-server` and `cma-server-egress` on a new install. Confirm that the file's remaining `egress` values survived the edit.

**2. The sandbox holds no secret.** Create a session with the vault of an environment variable credential, here one called `GITHUB_TOKEN` that lists `api.github.com`. Ask the agent to run both commands:

```bash
printenv GITHUB_TOKEN
curl -sS -H "Authorization: Bearer $GITHUB_TOKEN" https://api.github.com/user
```

Pass the first command if the printed value starts with `cma_ph_`, the prefix of a placeholder.

**3. The swap works.** Pass the second command if it prints the profile of the GitHub account behind the token. That output means the gateway exchanged the placeholder in the header for the real token on the way to the listed host.

**4. Extra headers are declared.** `Authorization` is the default. If a service reads its secret from a different header, `egress.swap_header_names` must contain that header and `Authorization` together. The Compose stack's equivalent is `CMA_EGRESS__SWAP_HEADER_NAMES` in `.env`.

**5. Java teams have been warned.** Tell anyone whose agents run Maven, Gradle, or similar Java tools that those tools will reach nothing while the gateway is on. They don't read `HTTPS_PROXY` and the related variables through which sandboxes find the gateway.